**Tool-calling modes, streaming and structured outputs through Google Cloud**

Forced tool use, parallel tool use and programmatic tool calling are all available on Claude Models on Google Cloud (Anthropic managed), the Anthropic-operated Claude API that customers call through their Google Cloud project. Message streaming is supported too, and it includes fine-grained tool streaming. Structured outputs come with strict tool use and typed structured output helpers. The MCP connector, the client-side MCP helpers and the tool runner are also offered, but as beta features. For the models that support any one of these, see **Availability** on the feature's page.